`compact()` in the Claude Cookbook's Python `InstantCompactingChatSession` includes a safety path for the case where session memory, the pre-built conversation summary, is not ready. It first waits up to 30 seconds on a running background thread. Should the memory remain missing, it calls `_create_session_memory` synchronously, and that compaction is not instant.

```python
if self.session_memory is None:
    if self._update_thread is not None and self._update_thread.is_alive():
        self._update_thread.join(timeout=30.0)
    if self.session_memory is None:
        self.session_memory = self._create_session_memory(self.messages)
        self.last_summarized_index = len(self.messages)
```